A bootcamp instructor, Noor, is preparing a live demo in which Claude creates a home page, an about page and a stylesheet while a checklist ticks along. She doesn't want to approve each file change herself in front of the class.

The Claude Agent SDK handles this with a permission mode. Its todo-tracking examples ask Claude to do real work on a project, so each one uses `acceptEdits`, which auto-approves the file edits that the work produces. TypeScript spells it `permissionMode: "acceptEdits"`, and Python spells it `permission_mode="acceptEdits"`:

```python
options=ClaudeAgentOptions(
    max_turns=15,
    permission_mode="acceptEdits",
    env={"CLAUDE_CODE_ENABLE_TODO_TOOLS": "1"},
)
```

The `env` entry is a separate setting. It keeps the Task tools, such as `TaskCreate` and `TaskUpdate`, on models where Claude Code otherwise doesn't provide them, meaning models other than Claude Opus 4.7, Claude Sonnet 4.6, Claude Haiku 4.5 and earlier. Other permission modes exist as alternatives.